A wholesale florist's ordering assistant has grown in several directions: staff chat with it in streamed, ongoing conversations, it checks stock through the company's own lookup tool, and a nightly bulk job drafts supplier emails. The developer wants long `claude-sonnet-5-5` answers to continue after a cutoff everywhere, using one shared loop.

Resumable Messages (a Claude API beta, header `resumption-2026-10-08`) lets a paused turn be resumed with a token, and it has specific rules for four combinations: the SDK, tools, message threads and the Message Batches API. Each path needs checking against its own rules before the loop is reused.

Two examples show why. The SDK's streaming helpers move an incomplete block from `content` to `incomplete_content`, whereas a raw stream doesn't fill `incomplete_content`. At a `tool_use` stop, the app adds that response's `content` to the turn's `assistant` message and must account for earlier responses, which can have tool calls too.